The Skill Creator plugin in the Claude marketplace includes one skill, named `skill-creator`. Under the heading "What's included," the plugin's listing shows this single item and labels it a Skill. Its description says that `skill-creator` creates new skills, modifies and improves existing skills, and measures skill performance, which closely matches the description given for the plugin as a whole.